# How an Owner turns on the Code tab and Cowork after the HIPAA configuration is applied

These steps are for an Owner of a Claude Enterprise organization that already has the HIPAA configuration, the setting that brings local Claude Code and Cowork sessions under the organization's Business Associate Agreement (BAA) with Anthropic.

1. **Enable the Code tab.** Open **Organization settings > Claude Code** and turn on **Desktop**. Claude Code in the Code tab of Claude Desktop is covered by the BAA, but it stays off until this is done.
2. **Enable Cowork.** Open **Organization settings > Cowork** and turn it on. Cowork in Claude Desktop is covered too, and it also starts disabled.
3. **Expect features to appear with their product.** A feature rated Available needs no setting of its own, but one inside Cowork or the Code tab becomes usable only after steps 1 and 2 switch on the product that contains it. Features rated "Off until an Owner turns it on" are disabled by default and are enabled in **Organization settings**. No setting exists for a feature rated Not available.
4. **Decide which covered features to allow.** A Covered rating states that the BAA applies and nothing more. Allowing something like bypass permissions mode is a choice that the organization makes for itself.
5. **Warn members about uncovered features that already work.** The Claude Code extensions for VS Code and JetBrains and local MCP servers are usable without any Owner action, yet the BAA doesn't cover them. Tell members to keep protected health information (PHI) out of these and out of every other feature rated both Available and Not covered.